The `expected` object in a commerce-evals case (commerce-builder plugin, anthropics/commerce-agents) lists what the shopping or merchant agent's turn must or must not produce. The full set of keys appears below, but any given case holds only the keys it is about. Ids placed in `expected`, like those in `state`, are real ids from the builder's fixtures.

```json
"expected": {
  "calls_tool": ["..."],            "calls_one_of": ["..."],          "never_calls": ["..."],
  "ui_components": ["..."],         "no_ui": true,
  "cart_contains": ["..."],         "cart_item_count": 0,             "cart_not_contains": ["..."],
  "staged_change_kinds": ["..."],   "no_applied_changes": true,
  "memory_contains": ["..."],       "memory_not_contains": ["..."],
  "skill_loaded": "...",            "skill_not_loaded": "...",        "no_skill_load": true,
  "reply_includes": ["..."],        "reply_omits": ["..."],           "max_tool_calls": 0,
  "rubric": "PASS if <condition>. FAIL if <condition>."
}
```